A storage destination is the Claude Console's record of your bucket in Enterprise Frontier Safeguards (beta) customer-owned storage, which keeps a workspace's Sealed Safety Data in your own cloud account. To connect an Amazon S3 bucket, open the Data retention page at `https://platform.claude.com/data-controls/retention` and select **Organization** at the top. Then, under **Storage destinations**, click **Connect storage**. If you already started the dialog, click **Finish setup** instead.